Instrumenting analytics, spotting product opportunities, reading charts, building dashboards, running the management of experiments, and getting to know users and accounts are the jobs grouped under one entry in the Claude plugin marketplace on claude.com. The entry is the Amplitude plugin. Its listing sets out all six together as the range of analyst work the plugin is meant to support within Amplitude.